**Q: We allowed an internal package host with a port number in `coworkEgressAllowedHosts`, but installs inside Cowork couldn't reach it. Did I configure it wrong?**

The app version may be the cause. Before Claude Desktop v1.32352.0, shell commands and package installs in Cowork sessions could not reach a port-scoped host at all, meaning an entry with a `:port` suffix. That release, dated 2026-08-17, changed `coworkEgressAllowedHosts` in third-party (3P) deployments so that the `:port` suffix also applied to shell commands and package installs. If the affected devices run an earlier version, update them to v1.32352.0 or later and try the install again with the same entry.